**Two paths to file methods in the SDK**

A developer building a recipe app wants to upload cookbook scans once and reuse them across many Claude requests. Autocomplete offers two similar paths to the file methods, and she can't tell which to pick.

Anthropic's SDKs expose the Files API, which stores uploads under a reusable `file_id`, in two namespaces. The stable namespace serves normal use, including her uploads. The beta namespace is for Files features that are in beta.

| SDK | Stable namespace | Beta namespace |
| --- | --- | --- |
| Python, TypeScript, Ruby | `client.files` | `client.beta.files` |
| C#, Go | `client.Files` | `client.Beta.Files` |
| Java, Rust | `client.files()` | `client.beta().files()` |
| PHP | `$client->files` | `$client->beta->files` |

Her backend is written in Python, so she calls `client.files`. The Files API itself is out of beta and needs no beta header.